The older your self-hosted Claude Managed Agents release is, the more upgrade changes apply. A deployment on 0.15.0 handles the new names and defaults that came after that release. One on 0.14.0 or 0.13.0 does the same work and adds the changes for 0.14.0 or earlier. Anything below 0.13.0 does all of that and has one more document to follow, the `CHANGELOG.md` file inside the 0.13.0 archive. Your release number appears in the name of the archive that you installed from.